A single QuickBooks API request returns no more than 1,000 rows, according to the QuickBooks reference of the month-end-prep skill in Anthropic's small-business plugin. A business with a high transaction volume therefore needs its data fetched in pieces. The skill's batch size is 500 rows, chosen to stay safely under the 1,000-row cap, and Claude is told to page through the data with the parameters `startPosition` and `maxResults`.